**Keeping only final text from Zoom live transcription**

Partial results are one of the common pitfalls named in the Zoom plugin's Windows Meeting SDK captions guide (anthropics/knowledge-work-plugins). Transcription messages whose type marks text as added, updated or deleted are streaming results, so an app that treats them as final handles unfinished text. The remedy given is the filter `GetMessageOperationType() == Complete`. Written out in full, the enum value that marks a finished sentence, and the sole one to process as final text, is `SDK_LiveTranscription_OperationType_Complete`.